A personal AI use policy, as taught in Claude Academy's AI Fluency for Creative Work course, is anchored by three questions. The first is where AI fits in your work and where it does not. The second is what you disclose and to whom. The third is when you will revisit the policy. The lesson "Putting It All Together" lists these among its key takeaways.